**I've got a Python dict of support tickets. How do I send them all to Claude as one batch?**

Create a Message Batch with the Anthropic Python SDK. Build one `Request` per ticket, giving it a `custom_id` (the ID returned with the result) and `params` (what goes to Claude, wrapped in `MessageCreateParamsNonStreaming`). Then pass the list to `client.messages.batches.create()`. Here `tickets` maps each ticket ID to its text:

```python
import anthropic
from anthropic.types.message_create_params import (
    MessageCreateParamsNonStreaming,
)
from anthropic.types.messages.batch_create_params import Request

client = anthropic.Anthropic()

requests = []
for ticket_id, text in tickets.items():
    prompt = f"Summarize this support ticket in one sentence:\n\n{text}"
    requests.append(
        Request(
            custom_id=ticket_id,
            params=MessageCreateParamsNonStreaming(
                model="claude-opus-5-5",
                max_tokens=4096,
                messages=[{"role": "user", "content": prompt}],
            ),
        )
    )

batch = client.messages.batches.create(requests=requests)
```

The two classes come from different modules, so copy both imports exactly. Keep `batch.id`, which you need for checking on the batch and fetching its results.